**Q: We have a release coming up and a webinar to follow up on. What do the launch and post-event templates in Anthropic's Marketing plugin look like?**

Both come from the plugin's `email-sequence` skill. The product launch template is 4-6 emails over 2-3 weeks: a teaser or pre-announcement, the launch announcement with full details, a feature spotlight or use case, social proof and early results, a limited-time offer or bonus, and a last chance or reminder. The event follow-up template is shorter, at 3-4 emails over 7-10 days: a thank you with key takeaways or recordings, a resource roundup from the event, a related offer or next step, and a feedback survey. Claude is told to adapt length and content to your goal and audience.